`thinking`, when absent from a `client.messages.create` call in the Anthropic Ruby SDK, is interpreted per model. Claude Opus 5, Claude Opus 5.5, Claude Opus 5.6 and Claude Sonnet 5.6 treat the absence as `{ type: "adaptive" }`. Claude Opus 4.7 and Claude Opus 4.8 treat it as no thinking. The call below therefore runs adaptive thinking, and the same arguments sent to Claude Opus 4.8 would run without thinking:

```ruby
client.messages.create(
  model: :"claude-opus-5-6",
  max_tokens: 16000,
  messages: [{ role: "user", content: "Solve: 27 * 453" }]
)
```